**From a session ID to local copies of the agent's work (Python)**

Given only a session ID, a Python SDK script can pull down what an agent wrote on a self-hosted Claude Managed Agents server. It lists the files scoped to that session, keeps the downloadable ones, and streams each to a path named after its ID. Both the list call and the download call need the same two betas, one of which enables the preview Files API. The transfer itself uses `client.beta.files.with_streaming_response.download`.

```python
client = Anthropic()
session_id = os.environ["SESSION_ID"]
betas = ["managed-agents-2026-04-01", "self-hosted-files-2026-12-09"]

for file in client.beta.files.list(scope_id=session_id, betas=betas):
    if file.downloadable:
        with client.beta.files.with_streaming_response.download(
            file.id, betas=betas
        ) as content:
            content.stream_to_file(file.id)
        print(f"Saved {file.filename} as {file.id}")
```